**Worked Example: Handing Claude Tag a Real Job**

Priya runs a product launch and owes her team a status update by the end of the day. Claude Tag, which is Claude working in a team's channels and threads, is in the launch channel. Normally she would write the update herself or ask a teammate to do it, and that makes it the right kind of job to give Claude: a real piece of work with a finished result.

**The request.** She asks in the place where she would ask a person, the launch channel. She tags Claude and writes: "Please draft this week's status update from the discussion here. List what shipped, what slipped, and who owns each open item." The launch discussion is in a channel Claude Tag is in, so Claude can already read it and starts from the team's context.

**The correction.** The draft lists the slipped items last. Priya corrects it while the work is in progress, as she would with a colleague: "Our updates put slipped items first." Claude Tag keeps notes about how the channel works, and a saved correction from anyone in the channel adds to them, so saving this one contributes to those notes.

**The benefit of the location.** Because the exchange took place in the channel the work belongs to, Marcus sees the draft and fixes a wrong owner on one item. When Priya leaves for a meeting, Dana continues the thread and finishes the update with Claude. What Claude learned about the update's format helps everyone in the launch channel, including people who were not part of this thread.